**`headersHelper` and when to use it**

`headersHelper` is a field in the Model Context Protocol (MCP) server configuration of a Claude Code plugin. It points to a script that outputs authentication headers as JSON. The MCP authentication reference in the plugin-dev toolkit, part of the mcp-integration skill in anthropics/claude-plugins-official, lists four use cases for these dynamic headers: short-lived tokens that need refresh, tokens with HMAC signatures, time-based authentication, and dynamic tenant or workspace selection.

```json
{
  "api": {
    "type": "sse",
    "url": "https://api.example.com",
    "headersHelper": "${CLAUDE_PLUGIN_ROOT}/scripts/get-headers.sh"
  }
}
```